**Transcript, ticket and log text as eval input**

Transcript, ticket and log text is real-world material used to build an eval (a set of test inputs, a runner and a grader) for a Claude-powered application. Other people wrote it, so it counts as untrusted. The danger appears at review time. Interpolated into an HTML page that the eval builder wrote by hand, any markup inside a case becomes part of the page, and a `<script>` tag buried in a support ticket runs in the browser of whoever opens the file.